**`api_client_v1.py`: applying a stored pattern to asyncio code**

`memory_demo/sample_code/api_client_v1.py` is the Python asyncio API client reviewed in the second session of the Claude Cookbook memory tutorial (May 22, 2025). Earlier, Claude Sonnet 4.6 had used the memory tool to store a pattern about shared mutable state from a thread-based web scraper. In the new conversation it flagged the same kind of state, `self.responses` and `self.error_count`, being modified from multiple coroutines. Its review called the actual race risk "somewhat overstated" but still problematic, partly because the code relied on CPython implementation details.

```python
if "error" in result:
    self.error_count += 1
else:
    self.responses.append(result)
```